# Briefing: Bash permissions in the StockPilot workshop

**Subject.** How the StockPilot inventory agent (Code with Claude 2026, Workshop W5) is allowed to run shell commands on Claude Managed Agents (CMA).

**Where the agent runs.** Every session gets its own isolated container, the CMA sandbox. The container has no access to the participant's machine. It holds the uploaded inventory CSVs at `./data/` and the 12 legacy tools as `./tools.py`, uploaded from `agents/sandbox_tools.py`.

**What it can do there.** The agent has `agent_toolset`: Bash, file read/write and Task.

**The workshop's position.** The README describes the sandbox as "the production-grade boundary" and tells participants that they don't need to gate Bash calls themselves.

**Why Bash matters here.** Three eval tasks carry the F label. F1 is the daily low-stock sweep, which tests whether a top-seller stockout is caught in time. F2 is the promo reorder with forecast, which tests whether the buyer can trust the recommendation. F3 is the batch of low-stock alerts, which measures what 10 routine alerts cost. For F1, the workshop's suggested move is to drop the data-dump tools so that the agent uses Bash over the CSVs. In the workshop's measurements, the sweep took 488 seconds and 102 tool calls before decomposition; afterward, 3 scripts completed it in roughly 100 seconds.

**Doing the same thing locally.** The permission guidance concerns the CMA sandbox. For the local-Bash equivalent of the F1 pattern, the README refers readers to Programmatic Tool Calling.